A security engineer named Ifeoma has written the rules that decide which prompts her company will let through to Claude. Part of her organization works in Claude Duet, and she is unsure whether her checks apply there and whether she can count on them to stop a request.

Her rules run through inference hooks, the feature on Claude Enterprise plans (generally available) in which Claude sends each prompt to a server the organization hosts and waits for an allow or deny answer. Hooks also run in Claude Duet. There is a caution attached, though: an organization should test its policy in Claude Duet before relying on it to block requests. Ifeoma should therefore try her policy in Claude Duet first and depend on its blocking only after that test.